**My request to attach our bucket failed with `storage_verification_failed`. Is the workspace half-updated now, and should I register a fresh bucket?**

For Admin API attach requests in Enterprise Frontier Safeguards (beta), the reason for a failure is in `error.details.error_code`. With the attach codes `storage_verification_failed`, `human_review_on_with_external_storage`, `approval_required`, `baa_confirmation_required`, `workspace_policy_violation`, `storage_not_attachable` and `storage_profile_mismatch`, a failed request changes nothing, unless its `message` lists changes that were saved. Read the `message` to find out which applies to you.

For your code in particular, look at `error.details.failed_checks` and do what it says. Don't register another customer-owned bucket yet: contact your Anthropic account team before taking that step.